Getting a certificate authority (CA) fingerprint out of a cluster takes three stages when a Claude Enterprise MCP tunnel was installed with Helm: fetch the stored value, decode the base64, and compute the SHA-256 fingerprint. The value sits under `ca.crt` in the secret named `mcp-tunnel` (or another install name, if you set one).

```bash
kubectl -n mcp-tunnel get secret mcp-tunnel -o jsonpath='{.data.ca\.crt}' | base64 -d |
  openssl x509 -noout -fingerprint -sha256 | cut -d= -f2 | tr -d : | tr A-F a-f
```

This holds from release 3.0.0 on, except for installs with your own server certificate, which follow a different command.